"Be careful with plant names. Think step by step. Give helpful advice." Lines like these now fill the system prompt of a gardening advice app built on Claude. No single edit looked wrong when the developer accepted it, yet the prompt has kept growing while saying little more.

The eval hill-climbing loop (`/claude-api hillclimb`), which edits an app and re-runs a fixed eval round after round, guards against this with a de-fluff pass. Before a proposed change is applied, three kinds of text are cut from it:

- platitudes
- restatements of default behavior
- advice with no operational content, such as "be careful" or "think step by step"

The pass runs every round because fluff builds up one reasonable-sounding sentence at a time. A proposed rule to ask which climate the garden is in would survive the pass. An added reminder to be thoughtful would be removed.